Thirty seconds and three retries are defensible settings in a Python script for an Agent Skill on Claude Platform when comments explain them. `REQUEST_TIMEOUT = 30` rests on HTTP requests typically completing within 30 seconds, with a longer timeout accounting for slow connections. `MAX_RETRIES = 3` balances reliability against speed, as most intermittent failures resolve by the second retry. Compare these unexplained lines:

```python
TIMEOUT = 47  # Why 47?
RETRIES = 5  # Why 5?
```

If their author lacks the right value, how Claude would find it is unclear. Such numbers are "voodoo constants" (Ousterhout's law).